**Keeping a TypeScript MCP App in step with Claude's theme**

A widget has to be themed when it connects and again whenever the host context changes. The order is to create the `App`, attach the change listener, await `connect()`, and then apply the initial context if it is defined. One function serves both moments by checking for each field before using it, and here it is named `applyHostContext`.

```ts
import {
  App,
  applyDocumentTheme,
  applyHostFonts,
  applyHostStyleVariables,
  type McpUiHostContext,
} from "@modelcontextprotocol/ext-apps";

function applyHostContext(ctx: Partial<McpUiHostContext>) {
  if (ctx.theme) applyDocumentTheme(ctx.theme);
  if (ctx.styles?.variables) applyHostStyleVariables(ctx.styles.variables);
  if (ctx.styles?.css?.fonts) applyHostFonts(ctx.styles.css.fonts);
}

const app = new App({ name: "my-app", version: "1.0.0" });
app.addEventListener("hostcontextchanged", (changed) => applyHostContext(changed));
await app.connect();
const initial = app.getHostContext();
if (initial) applyHostContext(initial);
```